**Q: Where's the approval gate in Chain 3 of Claude for Manufacturing? I see proposals listed on the morning page and figured that was it.**

There isn't one. Chain 3, the plugin's unattended overnight run, has no approval gate because it writes nothing. The items you see on the page are things the run relied on, listed as proposed and awaiting approval so that a person can accept or reject them when reading. The plugin's `approval-gates.md` file addresses your reading directly: "Listing a proposal on a page is not a gate."